A wedding-planning startup is dividing work between two engineers before building an agent on the Claude API. The agent will check the company's vendor calendar, click through venue websites and look up current information online, and nobody knows which parts they must build themselves.

With Claude tool use, the place where a tool's code runs determines the application's duties:

- The vendor calendar needs a user-defined tool. The team writes the schema (the description of the operation's inputs), runs the code and returns the results.
- Controlling a browser fits `browser`, an Anthropic-schema tool. Anthropic publishes the schema, and the team's application still handles execution.
- Online lookups fit `web_search`, a server-executed tool. The team enables it in the request, and Anthropic runs the code.

The calendar therefore needs both a schema and an implementation, the browser needs an implementation only, and search needs neither.